`_validate_test_result_modification()` is the function in `src/security.py` that enforces test verification in Anthropic's archived riv2025-long-horizon-coding-agent-demo repository. For a frontend test, it requires the coding agent to run Playwright, which saves two files: a screenshot at `screenshots/test-id.png` and a console log at `screenshots/test-id-console.txt`. The agent must open both with its `Read` tool. Only after that can it mark the test as passing in `tests.json`, the file where the agent tracks the pass or fail state of each test.